`resources` accepts memory store entries at session create in Claude Managed Agents, and the entry looks identical whether the session's environment is `self_hosted` or `cloud`. In Python the argument has this shape:

```python
resources=[{"type": "memory_store", "memory_store_id": ..., "access": ...}]
```

One session holds up to 8 memory stores. On a self-hosted environment, the entry takes effect only with a worker from the Python, TypeScript or Go SDK, and the feature is absent from Claude Platform on AWS and Claude Models on Google Cloud (Anthropic managed).